**Ruby SDK v2: minimal way to send a user message into a Managed Agents session with plain hashes?**

Call `client.beta.sessions.events.send_` with the session ID and an `events` list. Two `type` keys are needed, `"user.message"` on the event and `"text"` on the content block:

```ruby
client.beta.sessions.events.send_(
  session.id,
  events: [{type: "user.message", content: [{type: "text", text: "Hello Claude!"}]}]
)
```

Version 2 of Anthropic's Ruby SDK (Claude API version `2026-10-21`) turned required one-value fields into constants, but requests written as hashes are as they were, so neither key can be trimmed. Don't generalize from `client.beta.sessions.resources.add`. Its `type:` keyword did gain a default in v2, and you may omit it there.